Signing in with the CLI is how a developer working on their own computer gets a credential that the Anthropic SDK can find. That credential is one requirement for building the async tool loop, the background-tool program for the Claude Messages API that Anthropic's tutorial teaches. The SDK must also be at its latest version. Developers who follow the C# version of the program additionally need .NET 9 or a later release.